A retired mathematics teacher watching a run on a geometry problem notices that the closing stage launched only one worker, and she worries that steps were dropped by mistake.

She is seeing the SHORT proof tail of `/math-proof:siege`, the multi-agent skill in the math-proof plugin. The proof tail is the work done after the rounds end, and the short form applies when the ledger of claims already holds the headline goal settled and certified by two separate verify queries. It runs a draft, skips the refine step, skips the select step, runs a commit wave made of `DIR/r3_verify.md` alone, and then finalizes. DIR is the run directory. Since no select judge is launched to write that verify file, the orchestrating session builds it itself by shell concatenation, joining a fixed checking instruction to `DIR/proof.md`. It writes no r3_q query files.